`BetaManagedAgentsAgentParams`, imported from `Anthropic\Beta\Sessions`, is the typed value with which a Claude Managed Agents session names an existing agent by both `id:` and `version:`. It is passed as `agent:` to the beta call `sessions->create()`. When the agent declares MCP servers, that call also takes `environmentID:`, `asyncTools: ['type' => 'enabled']` and `vaultIDs:`, which lists vaults holding the servers' credentials. The form below requires Claude PHP SDK 1.0.0 or later.

```php
use Anthropic\Beta\Sessions\BetaManagedAgentsAgentParams;

$session = $client->beta->sessions->create(
    agent: BetaManagedAgentsAgentParams::with(
        id: $agent->id,
        version: $agent->version,
    ),
    environmentID: $environment->id,
    asyncTools: ['type' => 'enabled'],
    vaultIDs: [$vault->id],
);
```